**Q: For group visibility in Claude Enterprise, can I limit a setting to people inside the group? And can I hide a group from other admins?**

The first, yes; the second, no. Each of the three visibility settings (discovering the group, sharing resources with it, seeing its members) can go to "Group members" only or to "Everyone" in your organization. With both boxes unchecked, that setting stays off. The Visibility column in the groups list displays each group's current state, and changes may need a few minutes to show up in-app. Admin access is unaffected by these settings: Owners, Primary Owners, and custom roles with Identity & Access access can always see all groups.